Writing a driver for the beta `browser_toolset_20260801` in the Anthropic TypeScript SDK takes names from two modules. Generated types for what the model sends, like `BetaBrowserNavigateInput` or `BetaBrowserScreenshotInput`, come from `@anthropic-ai/sdk/resources/beta`. The class to extend, the constructor's options type and the per-call context type (`BetaAbstractBrowserToolset20260801`, `BetaBrowserToolsetOptions`, `BetaToolsetCallContext`) are exported by `@anthropic-ai/sdk/helpers/beta/toolsets`.

```ts
import type * as Beta from '@anthropic-ai/sdk/resources/beta'; // Beta.BetaBrowserNavigateInput
import {
  BetaAbstractBrowserToolset20260801,
  type BetaBrowserToolsetOptions,
  type BetaToolsetCallContext,
} from '@anthropic-ai/sdk/helpers/beta/toolsets';
```